Fast mode on Claude Platform runs the same Claude model with a faster inference configuration, giving up to 2.5x higher output tokens per second at premium pricing. Its status is not uniform: each model and platform combination that offers it is either available or in research preview. A Messages API request opts in with `speed: "fast"`, while Managed Agents takes `speed: "fast"` on the agent's model object. Microsoft Foundry differs, since the deployment sets the speed there. In the Python SDK:

```python
client = anthropic.Anthropic()

response = client.messages.create(
    model="claude-opus-5-5",
    max_tokens=4096,
    speed="fast",
    messages=[
        {"role": "user", "content": "Refactor this module to use dependency injection"}
    ],
)
```